Two features of a wedding-planning app both resend a lot of text to Claude. One is a chat that grows over many turns with a couple. The other builds quotes from fixed house rules, a vendor list refreshed weekly and prices refreshed daily. The developer has started writing code to track which part of each prompt can be reused.

Prompt caching in the Claude Messages API has a mode for each. For the multi-turn chat, start with automatic caching: add one top-level field, and the API places the breakpoint on the last cacheable block and moves it forward as the conversation grows.

```json
"cache_control": {"type": "ephemeral"}
```

For the quote builder, use explicit block-level breakpoints, putting `cache_control` directly on individual content blocks. Because the rules, vendors and prices change at different frequencies, separate breakpoints let them be cached as separate prefix sections.